A data-platform engineer named Marcus is writing one storage function that saves whatever any tool in his agent returned. He typed its parameter as `any` because joining dozens of result types by hand looked tedious.

`ToolOutputSchemas` in the TypeScript Agent SDK is that union, exported from `@anthropic-ai/claude-agent-sdk/sdk-tools`:

```typescript
import type { ToolOutputSchemas } from "@anthropic-ai/claude-agent-sdk/sdk-tools";

function serialize(output: ToolOutputSchemas): string {
  return JSON.stringify(output);
}
```

Its members include the file types `FileEditOutput`, `FileReadOutput`, `FileWriteOutput` and `NotebookEditOutput`; the search and web types `GlobOutput`, `GrepOutput`, `WebFetchOutput` and `WebSearchOutput`; and `AgentOutput`, `ArtifactOutput`, `AskUserQuestionOutput`, `BashOutput`, `McpOutput`, `MonitorOutput`, `ProjectsOutput`, `TodoWriteOutput` and `WorkflowOutput`. The union also covers the Cron types (such as `CronCreateOutput`), the Task types (such as `TaskListOutput`), plan mode (`EnterPlanModeOutput`, `ExitPlanModeOutput`), worktrees (`EnterWorktreeOutput`, `ExitWorktreeOutput`) and MCP resources (`ListMcpResourcesOutput`, `ReadMcpResourceOutput`, `ReadMcpResourceDirOutput`).